A research group wants to permanently retire one simulation session that went wrong, but its working folder holds results that nobody has saved elsewhere. An administrator has already frozen the agent.

Archiving is the way to retire a session on a self-hosted Claude Managed Agents server, and it stops an interrupted call from repeating. Order matters, because archiving is irreversible and `/workspace` can disappear at the stack's next check, possibly immediately. The sequence is:

1. Follow all the steps for stopping the session's sandbox.
2. Copy the files from `/workspace`.
3. Archive the session.

Permissions matter too. With the built-in roles, only an administrator can archive a session during a pause that an administrator set. A pause sent with the server API key falls in that category, since that key counts as an administrator.